Two colleagues who both have edit access to a shared design and who change it at the same moment may find that this doesn't work reliably. The same holds for larger groups working in one design project simultaneously. The capability is still basic, and it appears among the known limitations of Claude Design, Claude's chat-and-canvas feature for visual work, under the name multi-person editing.